Claude Models on Google Cloud is the name shared by two offerings that give a Google Cloud project access to Claude. The first, Claude Models on Google Cloud (Anthropic managed), is the Claude API operated by Anthropic. The second, Claude Models on Google Cloud (Google managed), consists of Claude models that Google operates within Google Cloud's Agent Platform. The label in parentheses identifies the operator.